An acquisitions analyst at a small apartment investment firm keeps her deals in Radix and uses Claude for most of her written analysis. She wants Claude to work with those deals directly, and she would prefer not to set up a server connection by hand and then look separately for instructions suited to underwriting tasks.

Radix Underwriting, a plugin listed in the Claude marketplace, covers both needs in one package. It provides skills for the Radix Underwriting MCP server, and the connection to that server comes bundled with the plugin. She gets the task-specific skills and the link to the server together.

To install it, she opens the Radix Underwriting listing at claude.com/marketplace/plugins/radix-underwriting and selects "Add to Claude", which opens in a new tab. The listing's "What's included" area shows the connector and the skills that come with it.